According to its `CLAUDE.md` guide, the Anthropic SDK for Python writes docstrings and comments in Markdown, not reStructuredText. The aim is to match the generated docstrings, which come from the Markdown descriptions in the OpenAPI spec. The guide lists four things to do:

- Put identifiers and literals in single backticks.
- Put examples in fenced code blocks.
- Write links as `[text](url)`.
- Place arguments under an `Args:` heading.